Governance evidence for the Plan stage of Anthropic's AI-native SDLC playbook is the committed `intent.md`, the markdown proto-spec of an idea. It carries the author, the timestamp and the full revision history, all logged in the git history of the intent home, the shared version-controlled place where these files live. The product owner approves, and the accept or reject decision that sends the intent into Stage 2: Design is recorded as the merge or the closing review.